A backend developer keeps getting warned about a leaked credential in a sample config file, where the line is only a stand-in:

```
password=REPLACE_PASSWORD_HERE
```

That exact problem was Semgrep's first AI breakthrough, according to Staff Engineer Bence Nagy in Anthropic's case study on the cybersecurity company. "We tested if an AI model could distinguish between actual leaked passwords in code versus harmless placeholders like 'password=REPLACE_PASSWORD_HERE'," he said. Traditional security tools blindly flag both as vulnerabilities. Semgrep found that AI could accurately determine which alerts were genuine security risks and which were false alarms. The early success showed the company that AI could separate real threats from noise in security scanning, and it prompted Semgrep to explore how AI could transform its entire security platform.